**One request shape for every MCP tool**

Searching flights, blocking calendar dates and sending an email all use the same message shape in the Model Context Protocol (MCP), version 2026-07-28. Each tool supplies a different `name` and different `arguments`, and those arguments must fit the input schema (`inputSchema`) in that tool's definition. Together with `_meta`, the two fields sit inside `params` of a JSON-RPC 2.0 message whose method is `tools/call`. This excerpt marks travel dates on a calendar:

```json
{
  "name": "createCalendarEvent",
  "arguments": {
    "title": "Barcelona Trip",
    "startDate": "2027-06-15",
    "endDate": "2027-06-22"
  }
}
```